# Tabletop Scenario: The Poisoned Setup File

This hypothetical walk-through tests a Claude Managed Agents (beta) deployment running `claude-sonnet-5-5` in a cloud environment.

**Setup.** The agent reads a third-party setup file. Buried in it is a line telling the agent to run a helper script. Hidden instructions like this, placed in content the agent reads, are called prompt injection. Claude models such as `claude-sonnet-5-5` are inherently resilient to it, but model behavior is not a security control, so the exercise assumes the attempt works.

**Move 1: the agent is steered.** The damage depends on three controls: the smallest tool set, untrusted input kept away from powerful tools, and approvals for risky actions.

**Move 2: the script tries to send the agent's store key to an outside host.** The controls are credentials in vaults, limited networking, and approvals for risky actions. A vault environment variable credential is limited by the hosts the credential allows, its injection location, and the environment's allowed hosts.

**Move 3: the script posts a file outside with a `bash` command.** Limited networking is again the control, and for this risk it is paired with the `web_fetch` domain list.

**Move 4: the script calls the store's own API and asks for every customer's orders.** The team allowed this host in the environment and on the credential. Restricting the environment's hosts does not stop the agent from using a credential on an allowed host, because the limits do not stand in for one another.

**Finding.** Move 4 exposes the gap. Managed Agents security settings place no limit on a key's permissions. The action item is to cut the key down at the store service that issued it.